**Reusing the mount path variable in my prompt template**

*Tidy idea for our Claude Managed Agents wrapper: one constant, `"/data.csv"`, used both as the file resource's `mount_path` and in the text "Analyze the file at …". Any catch?*

There is one: that prompt would point the agent to a location where the file isn't. A file resource's `mount_path` is rooted under `/mnt/session/uploads/`, so `mount_path: "/data.csv"` produces `/mnt/session/uploads/data.csv`, not `/data.csv`. Keep the constant, and add the prefix when you build the prompt:

```ts
const mountPath = "/data.csv";
const prompt = `Analyze the file at /mnt/session/uploads${mountPath}`;
```

Any instruction that directs the agent to an uploaded file should spell out the full `/mnt/session/uploads/...` path.